A workplace IT administrator is about to roll out a connector that staff have been asking for, and she wants to email each person who asked. So far she has been searching chat threads for names.

The List Connector Request Requesters endpoint in the Claude API gives her that list. In each entry returned by `GET /v1/organizations/connector_requests/{directory_connector_id}/requesters`, the `actor` field identifies the member who asked for the connector:

```json
"actor": {
  "email_address": "email_address",
  "name": "name",
  "type": "user_actor",
  "user_id": "user_id"
}
```

She reads `name` and `email_address` for the message and removes duplicates by `user_id`, because someone who asked again after a decision appears once per request. Only current members are listed.

The Connectors API is a beta limited to Claude Enterprise organizations, unavailable to Claude Platform (Claude Console) organizations or with HIPAA readiness enabled. Each call needs `anthropic-beta: ce-connectors-2026-09-16`.